**Unlinking and relinking as the answer to `invalid_grant` (Claude Platform Linked billing, beta)**

Unlinking a customer and having them link again resolves `invalid_grant` in two repeat-approval cases of Linked billing (beta). The first is a connection with `billing:attribution offline_access` that the customer approves again with the same scopes: the connection is unchanged, and relinking is how you get new OAuth tokens. The second is a retry after a scope change whose code exchange failed with a 5xx response, when the retried exchange returns `invalid_grant`.